**`/etc/apparmor.d/bwrap-userns-restrict` and Claude Code**

`/etc/apparmor.d/bwrap-userns-restrict` is Ubuntu's own AppArmor profile, present on Ubuntu 26.04, for example. It can override the bubblewrap profile you add so that Claude Code's Bash sandboxing can run. If the file exists on your system, disable it when you add your profile:

```bash
sudo ln -s /etc/apparmor.d/bwrap-userns-restrict /etc/apparmor.d/disable/
```

Keep in mind that your added profile lets programs other than Claude Code use bubblewrap to bypass Ubuntu's user namespace restriction until you remove it.